**Which version header value goes on a request for Claude Academy enrollments?**

Anthropic's example request for the beta List Academy Enrollments endpoint (`GET /v1/organizations/academy/enrollments`) sends `anthropic-version: 2026-10-21`. For this endpoint the header is an optional string. Here is the full call, which lists members' progress in Claude Academy courses:

```bash
curl https://api.anthropic.com/v1/organizations/academy/enrollments \
    -H 'anthropic-version: 2026-10-21' \
    -H "Authorization: Bearer $ANTHROPIC_API_KEY"
```

The second header carries the credential, which must be an Admin API key with the `read:academy` scope. Only Claude Enterprise organizations can call the endpoint; it is closed to Claude Platform (Claude Console) organizations and to organizations with HIPAA readiness enabled.